A museum's web team wants Claude to run a short script on public exhibition pages that counts images with missing captions. Their browser executor, the code that performs Claude's requested actions, can already evaluate scripts, and these sessions never log in.

In Claude's browser use tool, the member tool for this is `javascript_exec`, which is off by default. It is enabled with `configs` on the `tools` entry:

```json
{"type": "browser_toolset_20260801", "configs": {"javascript_exec": {"enabled": true}}}
```

Because `javascript_exec` runs with the page's full privileges, it should be used only in sessions that hold no credentials. The anonymous visits qualify; a session signed into the museum's content system would not. No beta header is needed. The tool runs on Claude Opus 4.8 and later, Sonnet 5 and later, Haiku 5.5, and Fable and Mythos models, and isn't available in Managed Agents.